Gradial uses Claude inside its own company as well as in its marketing platform. According to Anthropic's case study, Claude Code shifted how the engineering team works, and Cowork brought the same capability to the rest of the organization. Sales and marketing teams adopted Claude for everything from understanding product issues to tracking a rapidly growing customer base. CEO Doug Tallmadge called having that capability across every team "a force multiplier."